A graduate student named Tomás is repairing the analysis scripts for his thesis, and he has a seminar in ten minutes. All afternoon he has been sitting at the keyboard typing some version of "keep going" to his coding assistant. He would rather leave the room and let the work continue.

The `/goal` command in Claude Code exists for this purpose. It lets the user step away instead of needing to continually instruct Claude. The user supplies a completion condition, which is a description of the state that marks the job as finished, and Claude keeps looping across turns until that condition is met.

Before heading out, Tomás can run `/goal` followed by his condition, for example:

```
/goal the tests pass
```

The stated condition takes the place of his repeated prompts, so he can go to the seminar while Claude works toward it.